**Q: We're looking at the Claude for Manufacturing plugin for purchasing. I assume its supplier quote skill emails the suppliers and picks a winner for us?**

No, it does neither. The `supplier-quote-request` skill is written to draft, track and compare, and the buyer sends every email and makes every decision. Its supplier loop, steps 8 to 10 in `reference/supplier-loop.md`, covers the stretch between a released RFQ (request for quote) package and the incoming bids: who gets asked, what each supplier is sent, and who has not answered.

Three actions are ruled out. The skill never sends, never awards, and never decides that a supplier who went quiet has dropped out. If one of your bidders stops replying, the skill tracks the missing response, and the judgment about that supplier stays with your buyer.